**One slow start, different messages depending on where it appears**

A Claude Code process that fails to become ready in time is described according to where the person is looking. Someone chatting in the VS Code extension sees text beginning `Claude Code didn’t finish starting in time`, or `Claude Code did not finish starting` on extension versions v2.1.304 to v2.1.335. The extension's logs, its sign-in screen, and an Agent SDK application instead state the limit and Claude Code's own report, for example:

```text
Subprocess initialization did not complete within 60000ms. Claude Code did not answer the initialize request and reported no SessionStart or Setup hook running. Slow plugins, MCP servers, hooks that Claude Code does not report, disks or network can each cause this.
```